Graceful degradation, as defined in the Zoom plugin's authorization-patterns reference (part of Anthropic's knowledge-work-plugins repository), means skipping optional steps in a chain of Zoom API calls rather than failing the whole chain. In its example, an operation marked optional is skipped with a warning when the token lacks its OAuth scope:

```javascript
{
  name: 'getRecordings',
  required: false, // Optional - won't fail chain
  requiredScopes: ['recording:read'],
  execute: async (token, prev) => {
    const meeting = prev.find(r => r.name === 'getMeeting').data;
    return getRecordings(meeting.uuid, token);
  }
}
```

An operation with `required: true` still throws an error when its scopes are missing.